# Troubleshooting Long-Running Claude Computer Use Agents

These diagnoses draw on Anthropic's May 13, 2026 best practices, which apply to the Claude 4.6 family (Opus 4.6, Sonnet 4.6, Haiku 4.5) and Opus 4.7. Compaction here means replacing conversation history with a model-written summary. Anthropic's example summarization prompt requires eight headed parts, together holding everything the agent needs without re-reading the conversation: User Instructions, Task Template (if repeatable), Constraints and Rules, Actions Taken, Errors and Fixes, Progress Tracking, Current State and Next Step.

**The prompt cache misses on every turn.** Check whether old screenshots are removed one by one as they age out. That alters the prefix each turn. Pruning in batches keeps it byte-identical for several turns, with a single invalidation per prune.

**The agent drifts from its task after compaction.** User instructions were probably lost. Anthropic's prompt demands that they be preserved verbatim, after first having the model extract each instruction and constraint, check for a repeatable workflow and trace actions in order. Its first part reads:

```text
1. USER INSTRUCTIONS:
   - Complete initial task definition (verbatim when possible)
   - ALL specific requirements and criteria
   - Every "DO NOT", "ALWAYS", "MUST" instruction
   - Any corrections or feedback that changed the approach
```

**It repeats something that already failed.** Errors and Fixes exists for this. Anthropic's illustration is "I already tried clicking Submit; it doesn't work until the Terms checkbox is checked".

**It restarts or skips items.** Progress Tracking addresses that, and Actions Taken records past progress.

**It rebuilds a repeated workflow from scratch.** Task Template captures the pattern.

**It breaks a known restriction.** Constraints and Rules preserves those.

**It cannot tell where to resume.** Current State and Next Step supply a clear starting point.